To prove that its roles work, the team behind a wine-pairing app writes a smoke test that takes each AWS permission in a policy and calls the matching endpoint on Claude Platform on AWS. Four permissions leave the test with nothing to call.

Nothing is broken. These four IAM actions in the `aws-external-anthropic` namespace have no public API route:

- `CallWithBearerToken` lets a principal authenticate with an API key (bearer token) instead of AWS SigV4.
- `AssumeConsole` lets a principal open the Claude Console through the AWS Console federation flow.
- `ListAccountRateLimitIncreaseRequests` authorizes seeing the **Request higher limits** button on the Claude Console **Rate limits** page.
- `CreateAccountRateLimitIncreaseRequest` authorizes sending that request.

Because the two rate limit increase request actions lack a public route, the route-to-action mapping tables don't list them. The team should exempt all four from endpoint testing.